Client-side fallback has two known ways for its retry to break. The feature is beta middleware in the Claude SDKs that resends refused Messages API requests to models you choose. First, a retry preserves the fast mode setting `speed: "fast"`, and it can fail if the fallback model has no fast mode. Second, a retry fails when the request continues a message thread. The SDK tool runner uses threads by default, so tool runner apps are exposed to the second case.